# Worked example: one ticket classifier, two Claude models

A support tool labels tickets as billing, bug or feature request, and measurements showed the task was still too slow at `low` effort. The team wants Claude to answer with no up-front reasoning and is comparing Claude Haiku 5.5 with Claude Sonnet 5.5. These two models take different values in `thinking.type`, so the Python SDK script below asks the Models API first.

```python
client = anthropic.Anthropic()

for model_id in ["claude-haiku-5-5", "claude-sonnet-5-5"]:
    model = client.models.retrieve(model_id)
    if model.capabilities:
        types = model.capabilities.thinking.types
        print(model_id, "disabled:", types.disabled.supported)
        print(model_id, "between_tools:", types.between_tools.supported)
```

Each entry under `capabilities.thinking.types` has a `supported` flag. A Messages API request that sends a value flagged `false` comes back as a 400 error, which is why the lookup runs before any classification request. The `if model.capabilities:` guard reads the flags only when the model record has capabilities.

A model accepts one of the two values or neither. Claude Haiku 5.5 takes `disabled`, as does Claude Opus 5. Claude Sonnet 5.5 takes `between_tools`: it skips up-front thinking, while progress updates still arrive as thinking blocks. All three models permit this only at `high` effort or lower.

The team picks Claude Sonnet 5.5, and its request uses the matching value:

```python
response = client.messages.create(
    model="claude-sonnet-5-5",
    max_tokens=1024,
    thinking={"type": "between_tools"},
    messages=[{"role": "user", "content":
        "Classify as billing, bug, or feature request. "
        "Label only: The export button does nothing."}],
)
```

This request defines no tools, so Claude Sonnet 5.5 returns only text. Had the team chosen Claude Haiku 5.5, the model would be `"claude-haiku-5-5"` and the setting `thinking={"type": "disabled"}`.